The BlackRock Advisor Center connector for Claude can identify what its listing calls triggers in a portfolio. The examples it gives are excess cash, concentrated stock, fund concentration, and unintended exposures. A financial advisor can ask about these directly, and the listing offers prompts such as "Is this portfolio too concentrated in any single stock or sector?" as a starting point.